**I saw something called Product Legal in the Claude marketplace. What does it actually do?**

Product Legal is a plugin listed in the Claude marketplace, and its listing describes four jobs. It reviews product launches against your risk calibration, which the plugin learns from your past reviews during setup. It answers "is this a problem?" questions in minutes. It checks marketing copy for claims that need substantiation. And it flags upcoming launches that need legal review before anyone has asked for one. Quick questions go to its is-this-a-problem skill, full reviews go to launch-review, copy checks go to marketing-claims-review, and launch-watcher handles the early flagging.